The office manager of an appliance repair shop has checked the job log, and it backs up the technician. She wants to answer an angry review by quoting the log and the parts policy.

The review-reputation skill in Anthropic's Small Business plugin uses almost exactly this reply as its example of a bad one:

> We're sorry you feel this way. Our records show the technician arrived within the scheduled window and our policy clearly states that parts orders can take 5-7 business days. We pride ourselves on customer service and hope you'll give us another chance.

The skill lists three faults. The reply is defensive, it cites policy at someone who is upset, and it reads as a rebuttal to every future customer who finds it. The skill's preferred pattern names the specific problem, says what genuinely changed, offers a name and number, and stops.